**Question:** One of our Kubernetes clusters has no SPIRE at all, while our bare-metal hosts do run it. Must I install SPIRE in that cluster before its pods can use federated auth with the Claude API?

**Answer:** You don't have to. A Kubernetes cluster that doesn't run SPIRE can authenticate to the Claude API with its native projected service-account tokens. That path is Workload Identity Federation (WIF) with Kubernetes, a separate setup from the SPIFFE one.

Your bare-metal hosts can use WIF with SPIRE. It works anywhere SPIRE Agent runs, which covers Kubernetes pods, virtual machines and bare-metal hosts. On those machines the workload fetches a JWT-SVID (the signed JWT that SPIRE issues for its SPIFFE identity) and presents it to Anthropic's token-exchange endpoint.